In memory, encrypted, and not written to disk: those are the three properties Anthropic gives for how it holds a conversation between turns when a client sends only new messages to the Messages API. Holding the earlier conversation this way is what lets an agent skip resending its full history. The held conversation is called a thread, and the feature is message threads.